**Why the copied example failed after a model swap**

Tomasz, a student building a texting bot for a class project, copied a working example, changed the model to Claude Sonnet 5.5, and got a 400 error. Nothing else had been edited.

The example was the SMS chatbot in the Claude Cookbook notebook "Tool choice" (published May 15, 2024), which makes this call with the Anthropic Python SDK:

```python
MODEL_NAME = "claude-haiku-5-5"

response = client.messages.create(
    system=system_prompt,
    model=MODEL_NAME,
    max_tokens=4096,
    tools=tools,
    tool_choice={"type": "any"},
    messages=messages,
)
```

The setting `tool_choice={"type": "any"}` forces Claude to call one of the listed tools. The notebook picked `claude-haiku-5-5` on purpose, because Claude Haiku 5.5 accepts forced `tool_choice`, whereas Claude Opus 5.5, Claude Sonnet 5.5, and Claude Fable 5.1 reject it with a 400. Restoring the original model name fixes Tomasz's error. Staying on Claude Sonnet 5.5 calls for another approach, such as `{"type": "auto"}` with an explicit instruction naming the tool.